ModelMancer is a plugin listed in the Claude marketplace on claude.com. Its listing says that it "picks the right Claude model and effort for every task and helper agent." The stated goal of that selection is the best quality at the lowest cost. The listing also says that the plugin learns from the user's outcomes. These descriptions are the listing's own claims about what ModelMancer does.